The first hire at a three-person property-management startup has been asked to choose software for the sales pipeline, design work, and meeting notes. The company belongs to Anthropic's program for early-stage founders, and he wants to know whether membership helps with these purchases and how to claim anything on offer.

Members of Claude Startups have the Claude Startup Stack for this. It consists of offers from AI-native companies building on Claude, and it spans five areas: sales, design, data, meetings, and engineering. His three needs fall within those areas, so the Stack is worth checking before he buys. To claim an offer, a member redeems it with a code in the Claude Console. Each offer is redeemed this way.